The field `cache_read_input_tokens`, inside the `usage` object of a Claude API response, reports how many tokens this request took from the prompt cache. Those tokens are billed at a discounted cache-read price, and that price differs by model. When a multi-turn loop is caching well, the value spans the whole prior prefix, meaning everything accumulated in the conversation so far, and it increases from one turn to the next.